**Q: I clicked through Claude Code's bypass permissions warning a while ago. How do I get it back?**

When you accepted the `bypassPermissions` warning dialog, Claude Code wrote `skipDangerousModePermissionPrompt` with the value `true` to `~/.claude/settings.json`, which is why later sessions skip it. Remove that key from the file, or change its value:

```json
{
  "skipDangerousModePermissionPrompt": false
}
```

Then start an interactive session with `bypassPermissions` enabled. If the dialog still doesn't appear, the key may be set somewhere else, so check the other settings files where `skipDangerousModePermissionPrompt` can be set.